An internal communications specialist sees that a few colleagues have clever ways of using an AI assistant, yet their tricks never spread past their own desks. At GitLab, sharing specific Claude chats helped with this. Anthropic's Claude Enterprise case study on GitLab says the ability to share specific chats fostered a collaborative environment around AI use, with team members eager to pass their experiences and discoveries to colleagues.

The method was simple: people shared links to their chats. Taylor McCaslin, GitLab's product lead for AI and ML tech, described it: "There's a variety of people sharing links to chats to show the cool things they've done. The collaboration aspect is very powerful." This happened as GitLab teams used Claude for Work.